A community radio station's volunteer engineer generates show pages through the Claude API. Her system prompt includes Anthropic's sample design snippet, the `<frontend_aesthetics>` text that steers Claude away from generic fonts, colors and layouts. She wants more to read on the subject and has been piecing together tips from forum posts.

Anthropic points to a further reference: the full definition of the frontend-design skill. It lives on GitHub in the `anthropics/claude-code` repository, at this path:

```text
plugins/frontend-design/skills/frontend-design/SKILL.md
```

The direct address is https://github.com/anthropics/claude-code/blob/main/plugins/frontend-design/skills/frontend-design/SKILL.md. She can consult it alongside the snippet she already uses. A detailed guide is also available as a blog post on improving frontend design through skills, at https://www.claude.com/blog/improving-frontend-design-through-skills.